**Two Bundles disagree about a repo. Does the stricter one win?**

*One Claude Tag Bundle grants read-only on `acme/infra`. I removed write access from a second. I expected least privilege to apply.*

The stricter grant doesn't win. A session can write to a repository whenever any of its Bundles grants write access, even if another Bundle grants only read-only access. Bundles that Claude Tag manages count as well, a channel's own Bundle being one example. Check every Bundle that the session has before treating the repository as locked down.

Removal also doesn't reach backward: a running session keeps whatever it already copied from the repository. These rules cover repository changes in the Claude Tag API, which is in beta and available only to Claude Enterprise organizations.